A neuroscience postdoc splits his week among a mouse behavior study, a review article and a teaching assignment. The background for each is detailed. When he asks Claude about lecture slides, the surgical protocol is irrelevant, and when he asks about the protocol, the syllabus is.

Context of this kind, relevant to some conversations but not all, belongs in folders. Claude can keep the material organized in folders and pull it in only when it is relevant. He might have one folder for each of the three lines of work, and Claude reads a file when the task needs it.

The folders can be in a Claude project, a connected third-party cloud drive or on his computer. He should note that in a Claude project, Claude can read all of the files in every chat, so they take up room there.